Before her team's Model Context Protocol (MCP) server exists, Yuki has to build the panel that displays a fetched prompt. She needs a realistic stand-in reply for a code review prompt and has been guessing at field names in her mock data.

The object to imitate is `GetPromptResult`, which a server returns for a `prompts/get` request. Under MCP specification version 2026-07-28, a code review prompt comes back like this:

```json
{
  "resultType": "complete",
  "description": "Code review prompt",
  "messages": [
    {
      "role": "user",
      "content": {
        "type": "text",
        "text": "Please review this Python code:\ndef hello():\n    print('world')"
      }
    }
  ]
}
```

The `resultType` value is `"complete"`, and `messages` holds one message with the role `"user"` whose `content` is an object of type `"text"`. Because `description` is optional, Yuki's panel should also cope with its absence. In the full JSON-RPC response, this object sits under `result`.